**Python snippet for listing only org-owned plugins? Do I handle pagination myself?**

The Python SDK pages for you. This example uses the Plugins API, which is available to Claude Enterprise organizations and needs an Enterprise Admin API key with the `read:plugins` scope for listing:

```python
client = anthropic.Anthropic()

plugins = client.organization.plugins.list(owner_type="organization", limit=20)

for plugin in plugins:
    print(f"{plugin.id}: {plugin.name}")
```

Setting `owner_type="organization"` keeps the results to plugins the organization owns and leaves out those in members' personal marketplaces. The `for plugin in plugins:` loop requests further pages automatically as it needs them, so it continues past the first page with no paging code from you.